**App Attest and a workspace with Human Review off**

*We planned to bill our iOS app's Claude usage to a workspace where Anthropic Human Review is turned off. Any problem? We can always switch later.*

Two problems. App Attest doesn't work in a workspace with Anthropic Human Review turned off, and you can't switch later: an app integration, the Claude Console record that registers your app for App Attest, belongs to exactly one workspace that can't be changed after creation.

Before creating the integration for Claude for Foundation Models (the beta Swift package for OS 27), line up three things:

- the admin role in your Claude Console organization
- your Apple Developer Team ID
- a workspace to bill in which Anthropic Human Review is not turned off